The computer use tool, which lets Claude operate a desktop with screenshots, mouse, and keyboard, is eligible for zero data retention (ZDR), with restrictions that apply to Covered Models. It is a client-side tool: the screenshots and files from a session are captured and stored in your environment, not by Anthropic. Anthropic processes screenshot images and action requests in real time as part of the API call.